**Two setup steps for a tool that messages the user**

A tool that messages the user, such as the sample `send_to_user`, needs two pieces of setup alongside async tools on the Claude Messages API. First, it goes in `tools` on the conversation's first request, exactly as the wait tool does (the tool Claude calls to pause for a slow result). Second, the system prompt explains when to use it: for a report that Claude makes on one call before it uses `wait` for another. The same prompt tells Claude to reply in ordinary text when no call is running.